**Q: Feature Dev plugin: what are the steps?**

The Feature Dev plugin from the Claude marketplace walks you through seven phases:

1. Discovery
2. Codebase exploration
3. Clarifying questions
4. Architecture design
5. Implementation
6. Quality review
7. A final summary

Discovery, exploration, clarifying questions and architecture design all precede implementation, which fits the plugin's stated aim of building features systematically rather than jumping into code. After implementation come the quality review and the closing summary. Running the `/feature-dev` command, with or without a description of the feature, begins the workflow.